`max_tokens`, when set to a large value on a non-streaming Claude API call, can make the Python SDK raise `ValueError`. The SDK estimates how long the request will take, and it refuses a non-streaming request whose estimate exceeds about 10 minutes. The reason is that idle connections drop. The refusal applies to non-streaming requests only, so the same call can be made with `stream=True` or through `messages.stream()`. Explicitly overriding `timeout` suppresses the check as well.